Claude Tag lets a Slack user type @Claude in any thread or channel, no matter how long or messy it is. Claude picks up the context that everyone in the conversation already shares and reacts to context, decisions or open questions. Anthropic's example requests are running the numbers, filing a ticket and organizing a chaotic chat into action items.